# Eve Legal: A Timeline

Eve Legal is a North American legal-industry startup that builds on the Claude Platform. Its product is an AI-native platform for plaintiff-side law firms. The dates below are relative to Anthropic's customer case study of the company.

**Roughly two years before.** The platform launched.

**About one year before.** Eve moved its whole system from a retrieval-augmented generation (RAG) architecture to an agentic one, and the case study says its workflows earned their autonomy at that point. In those workflows, a newly landed document is classified by Claude, which then triggers the right workflow, extracts the contents, and folds them into the case chronology and downstream drafts. Lawyers work with the results conversationally, chatting with their cases inside Eve.

**The month before.** Eve expanded from managing cases to optimizing firms. The new scope covered attorney workloads, case prioritization, and revenue projections.

**At the time of the case study.** Over 1,700 firms ran on Eve, 500 of them added in that quarter alone, and the platform processed more than 12.5 million documents a month. The reported results for firms were:

- cases settled up to 60 days faster
- case life cycles running 50% faster
- settlement values increased by up to 30%
- up to 30 additional cases per lawyer per year across personal injury, immigration, and labor and employment

**On the roadmap.** Eve planned deeper agentic workflows, multi-step drafting, and agents that learn from a firm's feedback on everything from writing style to case strategy. Co-founder and Chief Product Officer Matt Noe described the direction as "Personalizing it per case, per lawyer, and per organization."